A greenhouse monitoring service leaves one session running through the week, and its lead agent starts a new helper for each batch of sensor logs. Only two or three helpers are ever busy, so the developer assumes there is always room for another. That assumption fails at the 26th helper.

In a Claude Managed Agents multiagent session (beta header `managed-agents-2026-04-01`), every subagent runs in a child thread, a context-isolated event stream with its own history. Threads are persistent: the coordinator can send a follow-up to a subagent it called earlier, and that subagent retains its prior turns. A session allows at most 25 child threads, and idle threads count toward that number just as working ones do.

A long session that needs more subagents therefore has to archive the threads that have finished. For the greenhouse service, that means archiving each batch's thread once its report is in and no follow-up is planned.